A museum's exhibit designer is putting together an interactive page with Claude Code and wants to include a high-resolution floor plan. The file is 27 MiB, and she remembers that the ceiling for uploads like this was 20 MiB.

That limit was raised in Claude Code 2.1.333. Asset uploads through the Artifact tool now accept files of up to 32 MiB, where the earlier maximum was 20 MiB. Her 27 MiB floor plan falls between the old limit and the new one, so it fits on version 2.1.333 without being shrunk. A file larger than 32 MiB is still above the limit, and she would need to reduce it before uploading it as an asset.